Librarian-turned-coder Farid has a catalogue helper that sometimes replies with a plain sentence and sometimes with an attached reading list. His chatbot relays the sentences, but the lists never reach Claude.

The helper is a Model Context Protocol (MCP) server, and the lists arrive as `resource` blocks rather than `text` blocks. The MCP client tutorial for TypeScript (TypeScript MCP SDK 2.0.0 or higher) handles both kinds when it converts a tool result for the Anthropic Messages API. A `text` block is passed on as text. A `resource` block that contains text becomes a text block holding `block.resource.text`.

```typescript
for (const block of result.content) {
  if (block.type === "text") {
    content.push({ type: "text", text: block.text });
  } else if (block.type === "resource" && "text" in block.resource) {
    content.push({ type: "text", text: block.resource.text });
  }
}
```

The check `"text" in block.resource` matters: a resource without text takes another path in the tutorial's full function and becomes a placeholder.